Since Amara restricted Claude's shell commands in Claude Code, her front-end builds keep hitting friction. The build writes to a cache folder outside the project and fails, and Claude Code asks before connecting to the package registry. She is tempted to switch the restrictions off altogether.

That isn't necessary. Bash sandboxing, the Claude Code feature she turned on with `/sandbox`, starts with narrow defaults: commands can write to the starting folder and a temporary folder, and Claude Code can ask before they contact a website or server she hasn't allowed. After turning it on, Amara can allow the folders, websites, and programs her work needs, such as that cache folder and the registry. The "Set up Bash sandboxing" guide shows how. Even when tuned this way, the sandbox guards against mistakes and isn't a security boundary.